**Q: Claude Haiku 4.5 accepted my request with `code_execution_20260120`, so it must support programmatic tool calling. Correct? And can I check this up front rather than by trial?**

Accepting the tool version doesn't prove support. Claude Haiku 4.5 takes `code_execution_20260120` and later versions of the code execution tool, but it does not support programmatic tool calling, the Claude API feature where Claude's code calls your tools from a code execution container. To find out before you send a request, look the model up in the Models API and read its `capabilities.code_execution.supported` value. If you want a Haiku model for this work, `claude-haiku-5-5` is a supported one.